A tech lead, Tomás, keeps pasting a template into his review requests: name the file, describe the problem, explain how it breaks. He wants each issue as a separate item instead of a long paragraph.

Claude Code has a built-in tool for that shape of output, `ReportFindings`. It reports code-review findings as a structured list so that Claude Code can render them. Every finding carries a file, a summary and a failure scenario. Claude can also attach an optional `category` slug, a short label such as `correctness` or `test-coverage`, so some findings may arrive without one. The tool has a specific trigger: Claude calls `ReportFindings` when active code-review instructions tell it to. If Tomás wants the structured list, the review instructions in effect have to call for it.